An engineer at a museum audio-guide startup uploaded exhibit notes as files last week. A new script that is supposed to use them points at a different area of the same account, and he isn't sure where the uploads actually live.

On Claude Models on Google Cloud (Anthropic managed), the Claude API that Anthropic runs behind a Google Cloud project, the answer is the workspace. An Anthropic organization can hold several workspaces, and every one has its own workspace ID. Files, skills, batches, Claude Managed Agents sessions, and other workspace resources belong to whichever workspace's ID was set for the request. His notes therefore belong to the workspace that the upload named. He sets that same ID for the new script, using the environment variable that the beta SDK client and the `ant` CLI read:

```bash
export ANTHROPIC_GOOGLE_CLOUD_WORKSPACE_ID="wrkspc_01AbCdEf23GhIj"
```